"Claude & the self-driving company" is a session from Code w/ Claude 2026. Its subject is making a company's operations fully legible to Claude. The session pairs that goal with two elements: one append-only log that collects all of the company's unstructured activity, and a role in which Claude guides product roadmaps, project planning and coordination with real authority.